At https://developer.salesforce.com/docs/platform/hosted-mcp-servers/guide/headless-360-mcp.html is the developer documentation that a Claude marketplace listing on claude.com recommends for learning more about a Salesforce server that gives teams access to Customer 360 data from the chat. The listing also states the server's status plainly as a Beta Service. That server is the Salesforce Headless 360 MCP Server.